**Reference card: reading a decoded Entra token against your Claude API federation settings**

The endpoint `POST /v1/oauth/token` exchanges a Microsoft Entra token for an Anthropic access token under Workload Identity Federation. A refused exchange returns an opaque `401` `authentication_error` whose message is `Authentication failed`. Look up the deny reason on the authentication history page of the Claude Console (`platform.claude.com/keys/workload-identity?tab=history`), then decode the Entra token and compare it claim by claim with the federation issuer (the record of who signs tokens) and the federation rule (the conditions a token must meet).

| Claim | Compare with | What to confirm |
|---|---|---|
| `ver` | App registration | Setting `api.requestedAccessTokenVersion: 2` yields v2.0 tokens. A reused registration with `requestedAccessTokenVersion` unset yields `1.0`. |
| `iss` | Issuer's `issuer_url` | The strings are identical. For v2.0: `https://login.microsoftonline.com/<TENANT_ID>/v2.0`. |
| `exp` minus `iat` | Issuer's `max_jwt_lifetime_seconds` | On AKS with Entra Workload Identity, a tenant token-lifetime policy or Continuous Access Evaluation (CAE) can push the `client_credentials` token past 7,500 seconds. Exchanges fail until the setting is raised to match. |
| `aud` | Rule's `audience` | The strings are identical. In v2.0 it is the audience app registration's client ID. In v1.0 it is the identifier URI passed as `resource`, such as `api://<APP_ID>`. |
| `azp` or `appid` | Rule's `claims` | The rule names the claim that is present. |

Start with `ver`, since it determines the expected `iss`, `aud` and client ID claim. A v1.0 token puts the caller's client ID in `appid`, and `appid` and `azp` never occur together in one token. A rule that matches on a claim missing from the token can never pass, so an `azp` match always fails for v1.0.